A Security posture attestation's author is readable by an Enterprise Admin API key under either of two scope setups. One is `read:org_audit` on its own. The other is the combination of `read:compliance_user_data` and `read:compliance_org_data`, with both present on the key. In either setup, the key sees who made the attestation only where the endpoint returns that information for the organization.